**`ant` version required by the Kubernetes sandbox worker**

`ant` 1.32.0 is the minimum version of the `ant` CLI for the worker in the Kubernetes recipe for Claude Managed Agents self-hosted sandboxes. That recipe runs one gVisor pod per session under the Agent Sandbox controller and installs with the `cma-sandboxes` Helm chart. Any release from 1.32.0 onward satisfies the requirement. The image build takes its `ant` release from `ANT_VERSION`, and a value below 1.32.0 still produces an image, but the worker inside it refuses to start.